# Troubleshooting: my idea for speeding up a Claude API call did not help

**Situation.** A developer brings one specific idea for cutting latency in an application that calls the Claude API, such as a shorter prompt. The idea is tried, and the wait per completed task barely moves.

**Possible cause.** The time may be spent somewhere the idea cannot reach. A change only shortens the part of the wait that it acts on.

**How to establish it.** Show the point with a measured number rather than an assertion. Time the current setup beside the changed one in the same run, on the same tasks and from the same client, and report how much of the wait falls outside the part that the idea affects. If the difference between the two setups is inside the run-to-run noise, the result is "can't tell", which differs from "no change".

**Should the change stay anyway, since it costs nothing?** Not on that basis. "Adds no cost" describes the bill. A change with no extra dollars attached can still shift the model's answers, so it is neither free nor safe by default. The project's eval, its quality-scoring task set, decides whether quality held.

**What to write up.** Report the few findings that affect the next decision: what the idea achieved, where the measured time goes, and which relevant options have not been tested. Leaving out the untried options misleads the reader, and listing every irrelevant one hides the useful content.

**Further reading.** Anthropic's cookbook "Latency optimization on the Claude API" is published at https://platform.claude.com/cookbook/latency-optimization-latency-optimization.